**The Restrict value of Claude Tag's guest setting**

**Restrict** is the default value of **How should Claude work in channels with guests** in Claude Tag. When it applies to a Slack channel's scope (the channel, its workspace, or **Slack** as a whole, where the value is set) and the channel includes at least one Slack guest account, Claude declines to help there. Its reply begins "Claude doesn't respond in channels that include guests" and goes on to suggest removing the guests or having a claude.ai organization owner change the setting.